A ticket in the backlog of a ski-resort snow-report app reads "switch who manages our Claude access on Google, to unlock more models". Nobody remembers who filed it, and the developer triaging the queue has to decide whether it deserves a sprint.

The app generates its reports through the Messages API, Claude's direct prompting interface. Google Cloud has two offerings that support it: Claude Models on Google Cloud (Anthropic managed) and Claude Models on Google Cloud (Google managed). Their stated support is the same. On each one, the Messages API is Available for all models, and it is marked stable on both.

The ticket's premise fails in either direction, because neither version lists more models for the Messages API than the other. The developer can close it with that note, or ask for a different reason if someone still wants the change.